One tool with a self-referencing schema does not prevent the rest of a Claude API request from using programmatic tool calling, the feature that invokes tools from Claude's code under `code_execution_20260120` or newer. The tool with the `$ref` cycle can keep its `input_schema` unchanged and be called directly, while its neighbors remain callable from code. To arrange this, leave `allowed_callers` off the recursive tool's definition or give it the value `["direct"]`.